A user's request to join an organization and a parent-organization join proposal are logged under separate names in the Compliance API feed at `GET /v1/compliance/activities`. Creating a parent join proposal yields `org_parent_join_proposal_created`, and approving or rejecting one yields `org_join_proposal_decided`. A user's request starts as `org_join_request_created`. An admin's approval of it is `org_join_request_approved`, while an instant approval is `org_join_request_instant_approved`. An admin's dismissal is `org_join_request_dismissed`, and dismissals done in bulk are `org_join_requests_bulk_dismissed`.